On his first week at a study site, a trainee coordinator hears that a visitor will check the numbers he typed in against the patients' charts. He wonders whether every entry gets checked.

The check is called source data verification (SDV). The monitor compares data in the electronic case report form (eCRF) to source documents, the original records such as medical records and lab reports, to verify accuracy, completeness and consistency.

His study's protocol was drafted with the clinical-trial-protocol skill from Anthropic's anthropics/life-sciences GitHub repository, which calls for two levels of SDV. Key data points get 100% SDV, and these are the primary endpoint, serious adverse events (SAEs), eligibility and informed consent. Other data points get targeted SDV, done on a sample of participants. Every SAE entry he makes is therefore compared to the original record, while entries outside the key list are checked for sampled participants only.